**Expanding what Claude owns in Claude Tag**

In Claude Tag, the recommended way to widen Claude's responsibilities is to extend trust a step at a time, separately for each kind of task. A person begins with tasks that they check. As they verify more of Claude's work and come to trust what it produces, they scope Claude to larger projects or to an ongoing job that it runs, with clear lines on which decisions come back to them.